An auditor has sent a security analyst a documentation request. It asks for drawings that show what is in scope, how the network is laid out and who owns each control. The analyst has the evidence but no diagrams yet.

In the Lucid plugin for Claude, the skill for this work is `lucid-audit-artifacts`. It creates evidence-based Lucid diagrams and supporting views for an audit or compliance documentation request. The subjects it covers include scope boundaries, protected-data flows, network topology, controls and ownership.

The analyst's three items match that list: scope boundaries, network topology, and controls with their ownership. After adding the Lucid plugin from the Claude marketplace, he can bring the auditor's request and his evidence to Claude and ask for those views as Lucid diagrams.